After a one-line change, a parking-garage operator's support agent backend gets a `400` on every call that manages the agent's saved notes. The change appended a second beta header to a list that the code sets explicitly.

Those notes live in a Claude Managed Agents memory store (beta), and memory store calls reject this pair of headers: `agent-memory-2026-07-22` together with `managed-agents-2026-04-01`. Sending both returns a `400` error on the Claude API, Claude Platform on AWS and Claude Models on Google Cloud (Anthropic managed).

The fix is a swap instead of an addition. On memory store calls, the code should send `agent-memory-2026-07-22` in place of `managed-agents-2026-04-01`. Session endpoints keep `managed-agents-2026-04-01`.

Amazon Bedrock follows a different rule. There, memory store requests carry only `managed-agents-2026-04-01`, and `agent-memory-2026-07-22` must not be sent.